**Q: I've got an old Mercado Pago Instore integration. I assume the Mercado Pago plugin for Claude Code only helps with new builds, so I'm on my own for moving it over?**

That assumption is mistaken. The Mercado Pago plugin's mp-integrate skill handles migration of legacy Instore integrations to the Orders API, in addition to its role as a wizard. As a wizard, mp-integrate covers ten products: Checkout Pro, Checkout API, Bricks, QR Code, Point, Subscriptions, Marketplace, Wallet Connect, Payouts and SmartApps. It is one of the four skills that the plugin's agent routes to, alongside mp-webhooks, mp-test-setup and mp-review.